A remote design agency's critique sessions begin with three people on camera and often end with a dozen. The developer wants existing pictures to change sharpness as more cameras come on.

The Zoom plugin's guide for the Zoom Video SDK for Web, in Anthropic's `knowledge-work-plugins` repository, changes quality by re-attaching each video:

```javascript
async function updateVideoQualities() {
  const participants = client.getAllUser().filter(p => p.bVideoOn);
  const quality = getQualityForLayout(participants.length);

  for (const participant of participants) {
    await stream.detachVideo(participant.userId);
    const element = await stream.attachVideo(participant.userId, quality);

    const container = document.getElementById(`video-${participant.userId}`);
    if (container) {
      container.innerHTML = '';
      container.appendChild(element);
    }
  }
}
```

Quality is an argument of `attachVideo()`, so each video is detached, attached again at the new level, and placed in its cleared container. The level depends on how many participants have `bVideoOn`. The helper `getQualityForLayout` returns `Video_360P` for up to 4, `Video_180P` for up to 9 and `Video_90P` above that when no one is spotlighted.